The credentials file of an Anthropic profile, `<config_dir>/credentials/<profile>.json`, is where the Claude SDK keeps token state: the cached `access_token`, its `expires_at`, and a `refresh_token` in the case of interactive sign-in. This file is secret. The profile's settings are stored separately in the non-secret config file, `<config_dir>/configs/<profile>.json`, which holds the `authentication` block, `organization_id`, `workspace_id`, and `base_url`. Here `<config_dir>` is the SDK's configuration directory.